A birdwatching journal script asks Claude to tidy field notes, and its author wants to see in the terminal where each request goes and which status code returns. Adding print statements at every call site has grown tedious.

One logging middleware covers them all. In the Anthropic Python SDK, middleware is a function that runs around each request, and the synchronous `Anthropic` client accepts it at creation:

```python
from typing import Any

from anthropic import Anthropic, APIRequest, APIResponse, CallNext


def logging_middleware(request: APIRequest, call_next: CallNext) -> APIResponse[Any]:
    print(f"-> {request.method} {request.url}")
    response = call_next(request)
    print(f"<- {response.status_code}")
    return response


client = Anthropic(middleware=[logging_middleware])
```

`APIRequest`, `APIResponse` and `CallNext` come from `anthropic`, while `Any` comes from `typing`. The first print runs on the way out and the second on the way back. Expect them to run again for each automatic retry.